**Q: The toolbar and controls are missing from my embedded Zoom meeting on the web. My stylesheet only has a basic reset at the top, and that can't affect Zoom's own interface, can it?**

It can. The Meeting SDK troubleshooting guide in the partner-built Zoom plugin for Claude names global CSS resets as the possible cause of a missing toolbar or missing controls in the Zoom Meeting SDK for web. It says specifically not to use this rule:

```css
* { margin: 0; }
```

The guide's solution is to scope your styles to your own app rather than applying them globally. It also lists global resets that break Zoom's layout as one possible reason for a "black screen" after joining a meeting.